Claude Enterprise includes three data controls: custom data retention, customer-managed encryption keys, and US-only inference. Anthropic presents them as part of what makes Claude Enterprise suited to organizations with real compliance obligations, next to identity and access, visibility and logging, network controls, and connector governance. Data retention controls, Anthropic notes, are currently available on Claude Enterprise only.